An empty commit, a clean rebase, or a clean merge of the base branch leaves a pull request adding and removing the same lines as before. On github.com, such a push may not produce a new review from Claude. If, in addition, no one has resolved an Important finding's thread since the earlier review, that review's result can be kept. Both requirements have to be met for the managed Code Review service to keep a result this way.